"The question was harmless, so should the user just see an apology?" asks a developer whose museum audio-guide app answers visitors through `claude-opus-5-5` on the Claude API. A visitor asked something ordinary about a natural-history exhibit, and the response came back with `stop_reason` set to `refusal`, meaning Claude declined it.

An apology need not be the end of it. When a benign request is declined, the remedy on Claude Platform is to retry it on another model. Three routes lead there:

- server-side fallback,
- client-side fallback, which uses a middleware that handles only calls to the beta Messages methods,
- the app's own retry code, which detects the refusal and sends the request to a second model.

Server-side fallback carries a caveat too: it never retries some refusal categories, so a refusal can still reach the app.